`${CLAUDE_PLUGIN_ROOT}/providers/` is the directory that the pre-meeting skill of Anthropic's Claude for Financial Advisors plugin tells Claude to list when an advisor asks to see what lies behind a citation. If it holds a folder named for the cited system, Claude reads every file in that folder and follows what it says about showing a cited source. The request adds nothing to the prep doc. Where there is no such folder, or the folder offers no guidance on showing one, Claude says it can't open the source from here and gives the citation and link as the doc carries them.